**Q: I assume the webinar on Claude Code costs for Google Cloud also deals with adoption, meaning how many of our people use it. Is that right?**

That is right. Measuring AI adoption across an organization is one of the listed topics of "How to control costs and show ROI for Claude Code on Google Cloud", an on-demand technical webinar on claude.com. The adoption measures it names include active developers, session counts, and how teams are using skills and plugins. The first two are counts of people and sessions, and the third looks at the way teams work with skills and plugins. Adoption is a separate topic from return on investment, which the webinar ties to commits, pull requests and cost per commit.